Why would a research assistant for birdwatchers continue a long answer on some days and not on others? Its developer turned on continuation for a model released before Claude Opus 4.8. Every request succeeded, yet pauses appeared only around server tool activity and never in the middle of a long species guide.

This matches how Resumable Messages (beta, header `resumption-2026-10-08`) treat earlier models. On the Claude API, support covers Claude Opus 4.8 and Claude 5 and later models. An older model still accepts a request with `"resumption": {"type": "enabled"}`, but it can pause only directly after a server tool call or a server tool result. A successful request therefore proves nothing about support. To pause at other points of a long response, the developer should switch to a supported model such as Claude Sonnet 5.5.